**Parsing digits and times in a Google project data controls response**

Code that reads the 200 response of the Claude API's beta Update Google-Managed Project Data Controls endpoint should expect strings for both the project's number and the times. A quoted value such as `"123456789012"` is the Google Cloud project's number, returned as a JSON string in `project_number`. A value in the form `"2019-12-27T18:11:19.117Z"` is a timestamp string. That form is used by the top-level `updated_at` field and by `expires_at` inside each `retired_keys` and `retired_buckets` entry.